# Change ticket: provision workspaces for ZDR traffic separation

**Goal.** Split Claude requests for our customers ("end customers") into two groups: those eligible for zero data retention (ZDR) and those who aren't.

**Applies to.** The Claude API, Claude Platform on AWS, and Claude Models on Google Cloud (Anthropic managed).

**Tasks**

1. *Organization admin:* create one workspace per group. The Default Workspace is off limits for both. On the Claude API, anyone whose organization role allows API access can use it.
2. *Organization admin:* enable 30-day retention on the workspace for customers who aren't eligible. A company whose Business Associate Agreement (BAA) covers protected health information (PHI) only under ZDR must keep PHI out of this workspace.
3. *Platform team:* review each new workspace before use, because nothing is copied from existing ones. Check spend limits and rate limits, and check data residency settings if US-only inference is in use.
4. *Platform team:* if ZDR terms were signed outside the Verification Portal, ask the Anthropic account team before any traffic goes through a new workspace.
5. *Service owners:* on the Claude API, issue each workload a credential per workspace that it uses, such as a service account's federated token. On the other two platforms, the request itself names the workspace.
6. *Service owners:* where one workload serves both groups, pick the workspace for each request from the eligibility results.

**Known risk.** A workload that switches workspaces loses access to some resources scoped to the old one. Review which resources are workspace-scoped first.

**Verification (Claude API).** Send a single request through each workspace and compare the `anthropic-workspace-id` response header with that workspace's ID. While ZDR access is still off, choose a model that doesn't require data retention.